**I'm new to this, so bear with me. If I hook Claude up to Zip, I assume it works with my own account and my own access rights, not some shared login. Have I got that right?**

Yes. The Zip plugin in the Claude Marketplace connects Claude to your Zip account, and according to its listing it works with your own data and your own Zip permissions. Zip is a procurement platform, and the purpose of the connection is to answer procurement questions in plain language. You might ask where a purchase request stands or which invoices belong to a vendor, and Claude answers from your Zip data under the permissions that you hold in Zip.